**A demand letter just landed on my desk. I think the litigation-legal plugin has a dedicated command for ones we receive, as opposed to ones we send. Am I right?**

Yes. In the litigation-legal plugin of Anthropic's anthropics/claude-for-legal repository, a demand letter that the company has received is handled with this command:

```
/litigation-legal:demand-received [path]
```

It outputs a `triage.md`, the analysis file that covers scope, merit, options and a recommendation, plus an optional response draft. Received demands belong to the plugin's `inbound/` folder, which is separate from `demand-letters/`, where outbound demands live. The triage and any response draft are meant for attorney review: a lawyer reviews, verifies and decides.